Dimitri, a QA engineer, asked Claude Code to run a test suite and got this line, after which nothing else happened:

```
The model's tool call could not be parsed (retry also failed).
```

He suspected a broken install and was about to reinstall.

The message describes something narrower. A response indicated that Claude was calling a tool, but no tool call was in it. Claude Code handles this by asking Claude to supply the missing call, and it asks up to two times. When both of those attempts come back with the same problem, it prints the line above and ends the turn. Versions before v2.1.307 asked only once before ending the turn.

Dimitri's way forward is to send another message in the session, which starts a new try.